The communication model of Claude Managed Agents (beta) is event-based and two-way. An application sends events to the agent, and the session sends events back to the application. This exchange supports streaming responses, interrupting or redirecting a session while it is running, and giving an answer when a session has paused for input.